Three rules describe `default_inference_geo`, a workspace setting in Claude Platform's data residency feature. First, it applies when a request omits `inference_geo`, the parameter that says where model inference runs. Second, its value must be one of the geos in the workspace's `allowed_inference_geos` list. Third, it is only a fallback, so an individual request can override it with any other allowed geo. Workspaces on Claude Models on Google Cloud (Anthropic managed) cannot change it from `"global"`.